Keeping users on the latest version of its software is the purpose Anthropic gave for possibly delivering updates automatically. Anthropic spelled out that option in a clarification that took effect on April 15, 2024. It was one of four key changes to the Consumer Terms of Service on that date, and Anthropic's summary listed it under the heading "Software updates".